"Always write for a ten-year-old" sits in the system prompt of an aquarium's exhibit-sign agent, yet signs drafted by its parallel helpers read like journal abstracts. The helpers are inline agents in a Claude Managed Agents (beta) workflow run, meaning agents defined by the workflow, the program that the agent wrote to spread out the job.

An inline agent inherits its model from the session agent, the agent the session runs, so a different model isn't the explanation. Its system prompt is the one the workflow wrote, not the session agent's. The name and description on its thread come from the workflow as well, and the server assigns a name when the workflow gives none. The developer should therefore treat the reading-level rule as something that must appear in the prompts the workflow writes, and describe it in the request as a requirement for every helper.